A platform architect at an engineering firm is reviewing a Model Context Protocol (MCP) design for slow simulation jobs. Before approving it, she asks whether the mechanism her team chose for unfinished work is part of the base protocol or an add-on.

Her team chose MCP Tasks, one of the protocol's concepts for asynchronous work. As of the MCP roadmap last updated 2026-11-16, Tasks (SEP-2663, where SEP stands for Specification Enhancement Proposal) is an extension and is not yet in the core protocol. The Core Maintainers expect continued work on it toward eventual inclusion in the core, under the Agentic Messaging Primitives priority area. That expectation sits beyond the deliverables prioritized for the roadmap period and is not a firm commitment. Her review should record Tasks as an extension that is still being worked on.